**Are `effort` and `inference_geo` mandatory when switching to Claude Opus 5.6?**

*I saw a Python snippet for Claude Managed Agents that sets both. Do I have to copy them?*

They're choices that you can change or remove. With an agent you've already retrieved, the beta Python SDK call looks like this:

```python
updated_agent = client.beta.agents.update(
    agent.id,
    version=agent.version,
    model={
        "id": "claude-opus-5-6",
        "effort": "medium",
        "inference_geo": "us",
    },
)

print(updated_agent.model)
```

Omitted settings reset. Without `effort`, a default level for the new model applies. Without `inference_geo`, which pins where inference runs, the agent loses its pin, or the API returns a 400 error if the agent lists other agents with the same pin. To keep fast mode on a model that supports it, add `"speed": "fast"`.